A React state loop around the Zoom root can leave the meeting container of a Zoom Meeting SDK web app re-rendering constantly, and a global CSS reset can affect layout and cause expensive reflows. Developers investigating CPU use should look for both. The two checks come from the Meeting SDK web performance and CPU reference in the partner-built Zoom plugin, part of the GitHub repository anthropics/knowledge-work-plugins.